With `networkPolicy.egress.enabled: true`, the Helm chart for a Claude Enterprise MCP tunnel starts from a default rule that permits traffic to pods in the release's own namespace. Naming even one server removes that rule. A complete inventory is therefore required, covering servers in the release's namespace as well as those elsewhere. Each is written like `{labels: {app: docs-mcp}, namespace: docs, port: 8080}` or `{cidr: 10.0.12.7/32, port: 9000}` and placed in `networkPolicy.egress.mcpServers`.